To improve the quality of a decision, an engineering leader can use AI as a thought partner to pressure-test it, question the assumptions behind it, and bring out alternatives. AI can also quickly condense complex business, organizational, and technical context into the risks, open questions, and key decisions needing attention. Both uses are listed as things attendees will learn in "AI as an Engineering Leadership Multiplier," a webinar on claude.com dated Oct 8, 2026.